`enumerate(messages)` supplies the ID for each message in Anthropic's Python example of batch content moderation on the Claude API. It yields an index, `idx`, with each message, `msg`, and both are placed in an XML-like tag, one tag per line:

```python
messages_str = "\n".join(
    [f"<message id={idx}>{msg}</message>" for idx, msg in enumerate(messages)]
)
```

These IDs let Claude refer to individual messages. The `id` returned for a violation corresponds to the position of that message in the batch.